`EXAMPLE_API_KEY` is the environment variable that holds the upstream API key in the example server of the mcp-builder skill's guide to MCP (Model Context Protocol) TypeScript SDK v2, published in Anthropic's anthropics/skills repository. The server reads it at startup. When the variable is missing, it prints a message with `console.error` and stops through `process.exit(1)`. When the key is present, upstream requests carry it in an `Authorization: Bearer` header.

```typescript
const API_KEY = process.env.EXAMPLE_API_KEY;

if (!API_KEY) {
  console.error("EXAMPLE_API_KEY environment variable is required");
  process.exit(1);
}
```